**Where does the `pluginver_…` value come from?**

*Newbie here. The archive download in the Claude Enterprise Plugins API wants a version ID, and the only thing I have is `plugin_01Hq3vX8kZcN2mB7pR4tY9wL`.*

That is the plugin's ID, and it leads you to the version ID by either of two routes. The first is to read the plugin with `GET /v1/organizations/plugins/{plugin_id}` and take one of two fields: `served_version_id` (the version members are served) or `latest_version_id` (the newest version). The second is to resolve the alias `latest`:

```
GET /v1/organizations/plugins/{plugin_id}/versions/latest
```

Take the `id` from that response. Whichever route you choose, pass the ID as `{version}` in `GET /v1/organizations/plugins/{plugin_id}/versions/{version}/content`, which needs a version ID and won't take `latest`. An Enterprise Admin API key with `read:plugins` covers these calls.